**What does "Who can link" have to do with getting connector sign-up going in Claude? I found it while poking around my OAuth app.**

**Who can link**, on the **Settings** tab of an OAuth app in the Claude Console, determines who can sign in through that app. When you prepare the app for sign-up with Claude from a connector, a Beta Service, the next step depends on the current value.

With **Test users only**, add your test users.

With **Limited to your organization**, you open the app to other people. This has a side effect: members of your organization who aren't test users can be stopped from signing in until Anthropic approves the app. If colleagues depend on that sign-in, account for the possible interruption before you open it.